After hearing that `tiktoken` misjudges Claude prompts, a developer building a tabletop role-playing companion in TypeScript considered installing `gpt-tokenizer` instead, hoping a different package would size his campaign notes correctly.

Swapping packages does not solve it. An estimate from `tiktoken`, from `gpt-tokenizer` or from any similar tokenizer is wrong for Claude. `tiktoken`, which is OpenAI's tokenizer, comes in roughly 15-20% low on typical text and much lower on code or non-English input.

The accurate alternative is the `count_tokens` endpoint of the Claude API, `POST /v1/messages/count_tokens`, which counts tokens against Claude models. The Anthropic TypeScript SDK exposes it as `countTokens`:

```typescript
const model = "claude-opus-5-6";
const messages = [{ role: "user", content: campaignNotes }];
const result = await client.messages.countTokens({ model, messages });
console.log(result.input_tokens);
```

Counts depend on the model, so `model` should be the ID his companion uses to generate replies.